**Checkout folders ending in `-2` or `-3`**

On a Claude Code self-hosted runner, two repositories in one session that would both use the folder name `app` end up in separate folders, `app` and `app-2`; a third would get `app-3`. The suffix is added whenever the name is already taken in that session. This one-folder-per-repository behavior arrived on November 6, 2026, when version 2.1.319 changed `CLAUDE_RUNNER_CHECKOUT_PATH`.